**Q: My setup script installs Claude Code on every machine first and then the TypeScript Agent SDK, since the SDK can't work without it. That's still required, right?**

For most installs, no. The TypeScript Agent SDK (`@anthropic-ai/claude-agent-sdk`) ships a native Claude Code binary for your platform as an optional dependency. On macOS with Apple Silicon, for instance, that platform package is `@anthropic-ai/claude-agent-sdk-darwin-arm64`. Running `npm install @anthropic-ai/claude-agent-sdk` normally gives you both the SDK and the binary, so the separate Claude Code step can usually go.

A separate install still matters when your package manager skips optional dependencies. In that case the SDK throws `Native CLI binary for <platform>-<arch> not found`, and you set the `pathToClaudeCodeExecutable` option to a `claude` binary that you installed yourself.